**Eight stores, 10,000 memories, 100 kB each**

Eight stores per session, 10,000 memories per store and 100 kB (roughly 25k tokens) per memory are the ceilings on cross-session persistence in Claude Managed Agents. Anthropic's launch-your-agent repository, in its inventory of primitives, advises splitting content into numerous small files that each cover a narrow topic. It also suggests dividing those files among multiple stores by scope, for instance a store for each user alongside a shared reference store kept read-only. The feature these numbers govern is the memory store.